Where should a list of pre-approved network destinations live? Chen, a tech lead, wants some hosts approved for everyone on a repository and a few more just for himself, and he isn't sure which Claude Code file accepts them.

The `sandbox.network.allowedDomains` key, which pre-allows domains for sandboxed commands, can go in any of the four settings files: user (`~/.claude/settings.json`), project (`.claude/settings.json`), local (`.claude/settings.local.json`), or the managed settings that an organization deploys. Project and local settings come with limits, so entries in those two files don't always apply.

One condition overrides all of this. When `sandbox.network.allowManagedDomainsOnly` is set, only managed settings count for `allowedDomains`. If Chen's organization has turned that key on, domains he adds in his user, project, or local file won't join the allowlist.